The lead of a hospital's facilities team wants to write reusable instructions for Claude that her whole crew can use, and she needs a single place that explains the job from start to finish, including how to check that it works and how to get it to others. "The Complete Guide to Building Skills for Claude", published on claude.com, is written for this. A skill is a folder of instructions that teaches Claude a task or workflow, and the guide covers building effective skills from planning and structure to testing and distribution. It addresses people building a skill for themselves, for their team or for the community, so her team case is one it names. Throughout, it offers practical patterns and real-world examples, and it is listed as a 31 min read.